**`tasks/result` as a blocking trap**

`tasks/result` was a method of the experimental tasks in the Model Context Protocol `2025-11-25` specification. A client that observed `input_required` had to call it prematurely so the server had an SSE stream for side-channeling elicitation or sampling requests. The call then blocked until the entire operation completed. SEP-2663 (created 2026-04-27) labels this a blocking trap: it forced long-lived persistent connections that many clients and servers do not want to implement, and it conflicts with SEP-2260, which disallows unsolicited server-to-client requests.